Box, an Intelligent Content Management platform, evaluates models by grading the deliverables that AI agents produce. The test cases are built by experts and do not use actual customer content. For each task, an expert writes a rubric of weighted criteria. These rubrics include traps, which penalize a model for confidently stating something that the documents don't support.